A glassware manufacturer's kiln-log summarizer is retired, and its engineer starts hand-writing a Terraform command to revoke Anthropic's permissions on an Amazon S3 bucket while keeping the data. The command already exists. For customer-owned storage in Enterprise Frontier Safeguards (EFS, in beta on Claude Platform), the header of the bucket's Terraform file contains a removal command that removes only the roles and their policies.

Removing access is the last step of leaving a bucket, after Anthropic's record of it (the External Storage) is deleted. To do it:

1. Open the folder that holds the bucket's Terraform file.
2. Run the header's removal command with the region and the values used at setup.
3. Expect warnings about `-target`.
4. Verify that each resource in the plan is an `aws_iam_role` or an `aws_iam_role_policy`, and only then type `yes`.

A later apply creates the roles again.